An illustrator, Odile, has claude.ai open in her browser. She subscribes to the Max plan and has read that she can now claim a name and have a page for sharing her artifacts, but she can't see where to click to get going.

The starting point is her own name on the screen. Creating a Claude profile begins with two steps:

1. Select your name or initials at the bottom left of claude.ai.
2. Select Create Claude profile.

The profile lets Odile pick a unique @name and share her artifacts on her own page, at a link like claude.ai/u/your-username. Her plan qualifies because Claude profiles and usernames are in beta on Max and Ultra plans; Anthropic announced their arrival on Max on December 15, 2026.